**I'm mocking a streamed advisor call for tests. What should the fake stream do while the advisor thinks?**

Almost nothing. With the beta advisor tool on the Messages API, the advisor model's sub-inference does not stream, so the executor's stream pauses while it runs. In your fixture, emit the `server_tool_use` block with `name: "advisor"`, which signals that a call is starting, and begin the pause at that block's `content_block_stop`.

During the gap, only standard SSE `ping` keepalives arrive, roughly every 30 seconds. Write two cases: a long pause with pings and a short one with none, since short advisor calls might show no pings. End the pause with the complete `advisor_tool_result` in a single `content_block_start` event.